Emails about the upcoming code freeze go unread at Ana's web agency, and none of her developers build iPhone apps, so simulator tooling in their Claude Desktop coding sessions is unwanted.

Two settings in the JSON on the Enterprise Admin Console's **Claude Code** page cover both wishes in Claude Desktop 20.24353.0 or later. With `companyAnnouncements`, the Code tab shows her announcement. The exception is SSH sessions, where the announcement doesn't appear, so developers working that way need the news by another route. Setting `disableMobileSimulatorTools` to `true` means Claude doesn't get its iOS Simulator tools:

```json
{
  "disableMobileSimulatorTools": true
}
```

Ana enters the settings as a JSON object at **Organization settings > Products > Claude Code** and clicks **Save changes**. Values that were saved earlier also apply once the app reaches that version.